The GitHub repository anthropics/claude-plugins-official serves two roles. It is the home of the plugins that Anthropic itself makes for Claude, and it holds the plugin marketplace for Claude Code that is named `claude-plugins-official`. Its README, titled "Claude Plugins", opens by describing the repository as "Anthropic's own plugins for Claude, and the `claude-plugins-official` marketplace for Claude Code."